**Files API upload plus container upload block**

The container upload block is a reference, placed in a Claude Messages API request, to a file that was uploaded earlier with the Files API. Its job is to supply input for Agent Skills, the folders of instructions, scripts and resources that run in the code execution environment. Two actions are involved and they happen in order: the developer uploads the file through the Files API, and then the Messages request points at that file with the block so the Skill can work on it.